The plugin name is the unique identifier in a manual (upload-based) organization marketplace on Claude Team and Enterprise plans. Uploading a new ZIP file with the same name, such as `legal`, updates that plugin and saves it as a new version. Members get it automatically unless it hasn't passed the organization's security scan or someone already chose a specific version. Earlier versions aren't deleted, and members who can see the plugin can still open them and read their files.